`n:<text>` and `o:<text>` are text filters for the session list in Claude Code agent view (research preview, opened with `claude agents`). Type one at the start of the dispatch input at the bottom of the screen. `n:` matches a session's name or its first prompt, as in `n:login`, and requires Claude Code v2.1.287 or later; `Ctrl+F` finds sessions by name with this same filter. `o:` matches a session's result, as in `o:merged`. With nothing after the colon, `o:` lists every session that has reported a result.